# Precedence of prompt cache TTL controls in Claude Code

Claude Code's prompt cache TTL (time to live) controls are checked in a fixed order, and the first match decides a request's TTL. A "bucket" is either the main conversation or everything else.

1. `FORCE_PROMPT_CACHING_5M=1`
2. The bucket's environment variable (`CLAUDE_CODE_PROMPT_CACHE_TTL` or `CLAUDE_CODE_SUBAGENT_PROMPT_CACHE_TTL`)
3. The bucket's setting (`promptCacheTtl` or `subagentPromptCacheTtl`)
4. For subagent requests, `cacheTtl` in the `experimental` frontmatter field (v2.1.248 or later; `1h` is ignored while a subscription uses usage credits)
5. `ENABLE_PROMPT_CACHING_1H=1`
6. The bucket's default

Steps 2 and 3 require v2.1.242 or later.